Only two items reach your OAuth token endpoint by default when a self-hosted Claude Managed Agents server trades an assertion for a short-lived model gateway token: the `grant_type` and the assertion itself, which is the signed statement that your HTTP callback returned. An endpoint that also requires a client ID or a scope won't get one unless you configure it. Add `client_id`, `scope`, `params`, or `auth`, whichever the endpoint requires, next to `token_url` and `grant_type`. All of them belong in the `exchange` block of the `oauth_exchange` credentials in the server's settings file.